While reviewing her deployment, a tenant administrator at a regional water authority notices that the engineering organization has people using Claude, yet she never handed it a share of any purchased total. The organization defines its own access levels, and she worries that she skipped a setup step.

She may not have. In Claude for government, a seat pool is a billing account's supply of seats, each entitling one person to use Claude, which tenant administrators divide among organizations on the **Seats** page in the tenant admin portal. Not every organization depends on one. Organizations that **create their own seat tiers** don't need a pool. If engineering is such an organization, she has no pool allocation to make for it. Dividing seats on that page applies when a billing account has a pool.